Endpoints that nothing calls and no traffic reaches are tedious for people to track down. An AI model can produce that list when it has read access to both the traffic logs and the codebase, and from there it can describe the effect of removing each entry. Anthropic presents this as a way to reduce exposed surface, under the label "Pruning stale code and systems," in the guidance "Preparing your security program for AI-accelerated offense."